**Q: My practice leans on planning, tax transitions and private funds more than on stock picking. Which Claude for Financial Advisors connectors are relevant to me?**

Anthropic's README for the Claude for Financial Advisors plugin lists several. For tax, J.P. Morgan Asset Management's 55ip lets advisors evaluate the tax impact of moving a client's holdings into a new portfolio. For planning, MoneyGuide brings a household's net worth, probability of success and goals, and Conquest Planning brings its Strategic Advice Manager planning engine. Wealth.com gives a structured view of each client's estate plan and full balance sheet. For alternatives, iCapital brings holdings and performance across private funds, while CAIS lets advisors query fund data and see public and private holdings together.